# Design Note: Prompt Caching Across a Workflow Fan-Out

**Context.** A Claude Code dynamic workflow is a script that orchestrates subagents, and a fan-out is a step in which it launches many similar agents, such as one reviewer per file. Those agents often begin their requests with identical tool definitions and an identical system prompt. This opening portion is the prefix, and the prompt cache lets a later request read it instead of processing it again.

**When sharing works.** Agents in one run can read each other's prompt cache. Two agents build the same prefix when six properties match:

- model
- effort level
- agent type
- tools
- output schema
- working directory

Timing matters too. An agent reads a matching sibling's cache on its first request if it starts after that sibling's response has begun.

**Staggered start.** Matching agents launched at the same instant would each process the prefix uncached. Claude Code avoids this by letting the first agent go and holding the others until its response begins. The held agents are then released together, and their first requests read the shared prefix. `CLAUDE_CODE_WORKFLOW_PREFIX_STAGGER_MS` caps the hold in milliseconds. Its default is `5000`, so siblings start at most 5 seconds after the first agent, and a value of `0` turns the hold off.

**Cache lifetime.** The time to live (TTL) is how long a cache entry lasts. Requests from workflow agents sit outside the main conversation's cache TTL bucket, so their cache holds for five minutes by default, and a Claude subscription does not change that. Setting `subagentPromptCacheTtl` to `1h` extends it to an hour. The trade-off is price, because the API bills 1-hour cache writes at a higher rate.